**Where does the text in my `tool_result` end up when Claude's code, and not Claude directly, asked for the tool?**

It becomes the return value of a function call. Under programmatic tool calling on the Claude API (code execution version `code_execution_20260120` or later), a tool that allows a code execution caller shows up in Claude's code as an async Python function. The function accepts one dict holding the arguments and returns a string, and that string is the text of the `tool_result` you sent. When structured data is needed, the code parses the string itself:

```python
rows = json.loads(await query_database({"sql": "<sql>"}))
```

Here `query_database` is the developer's tool, `{"sql": "<sql>"}` is the single dict of arguments, and `json.loads` converts your returned text into rows.